**Code execution container: memory, disk and CPU**

The code execution container, the sandbox in which the Claude API code execution tool runs commands and edits files, has three hardware limits. Memory is 5 GiB of RAM. Disk space is 5 GiB of workspace storage. Processing power is 1 CPU. The memory and disk figures are the same number but describe separate resources.